**Q: I'm reviewing a deck made with the pitch-deck skill from anthropics/financial-services. One slide has a little ² next to a number and nothing explaining it at the bottom. That breaks the skill's rules, right?**

Yes. The pitch-deck skill, which populates investment banking PowerPoint templates in Anthropic's Pitch Agent plugin, says that all superscript numbers (¹, ², ³) in a slide body "MUST have corresponding Notes entries." The Notes line is the second line of the footnote, where numbered remarks appear, such as `(2) Includes both B2B and B2C segments`. A ² in the body therefore needs a matching (2) there. The skill also requires that all source citations be included in footnotes, so check the Sources line on that slide as well.